Kenji buys software for a mid-sized design studio and is comparing two business plans. His developers want automated bug checks on their code changes and a way to work from their phones, and he wonders whether these are reserved for the larger plan.

They are not. Anthropic's Claude Code product page lists four items as available on both the Team and Enterprise plans:

- Code Review
- Claude Code on web and mobile
- Claude Cowork
- Claude Design, Slides, and Docs

Code Review answers the first request: for Team and Enterprise plans using GitHub, it checks pull requests (proposed code changes) for bugs. Claude Code on web and mobile answers the second. Kenji's choice between Team and Enterprise therefore rests on other features. Usage limits apply, and Anthropic can change prices and plans at its discretion.